An engineer building a route planner for a delivery fleet caps how many tokens the model may spend reasoning about each schedule. His Claude API request carries a fixed thinking allowance, where `N` stands for the token count:

```
thinking: {type: "enabled", budget_tokens: N}
```

Pointed at Claude Opus 4.7, that request comes back as a 400. The budgeted form of thinking is removed on Claude Opus 5.6, Claude Sonnet 5.6, Claude Opus 5.5, Claude Opus 5, Fable 5, 5.1 and 5.2, Opus 4.8 and Opus 4.7. Changing the number does nothing for him, because these models reject the form itself. Its replacement is adaptive thinking, which he requests without a `budget_tokens` value:

```
thinking: {type: "adaptive"}
```